A postdoc in immunology is weighing job offers in Australia and wants to know which institutes have real depth in her field and in the neighbouring ones she hopes to work across. One name on her list is the Garvan Institute of Medical Research. Anthropic's customer Q&A, titled "How the Garvan Institute is changing the way it does science with Claude," describes Garvan as one of Australia's leading biomedical research institutes and names three areas of deep expertise: genomics, immunology and cancer. Her own discipline is one of the three, and the other two are fields she could collaborate with inside the same institute. The Q&A features Garvan's Chief Scientific Officer, Professor Sarah Kummerfeld, along with Professors Joseph Powell and Daniel MacArthur, who discuss drug discovery and rare disease diagnosis.